**I only meant to limit browsing in Claude Desktop's Code tab, but now the built-in browser is restricted in chat and Cowork as well. Why?**

The two browser keys reach beyond the Code tab. Setting `browserExternalPageTools` or `disableBrowserExternalNavigation` also restricts Claude Desktop's built-in browser in chat and in local, full VM sandbox, and remote Cowork sessions. Desktop reads these keys itself, separately from Claude Code, from the admin console or from the machine's Claude Code MDM policy or managed settings file.

The effects in Cowork and chat differ by key. With `browserExternalPageTools` set to `"disabled"`, Claude can't use its tools on pages in the built-in browser, including localhost pages. With `disableBrowserExternalNavigation` set to the JSON boolean `true`, the built-in browser is turned off; the string `"true"` is ignored.